Seeing `$0.000` or `0` all the way down a column of an eval report should not be read as a real measurement. In the full report viewer used by `/claude-api build-eval`, that pattern shows the corresponding field was never written by the runner script. The rule covers every perf column, since each is expected to hold meaningful values.